Timetables, fare rules and the underlying model have all changed since a ferry operator released its Claude-based booking helper. The developer has no numbers showing whether the packaged procedures still work or which ones get sent.

The procedures are Agent Skills, and this is the monitor step of their lifecycle. It has three parts: tracking usage patterns, collecting feedback from users, and rerunning evaluations periodically to detect drift or regressions as workflows and models evolve.

Usage data takes some work on the developer's side, because usage analytics are not currently available through the Skills API. Tracking which Skills are included in requests requires application-level logging. The developer adds a log line wherever the app assembles a request, recording the Skills attached, then schedules recurring evaluation runs and adds a feedback prompt for booking agents.